**Decision guide: same thread or new thread in Claude Tag**

In Claude Tag, where Claude takes tasks in Slack, every thread runs its own session, and that session carries the whole conversation into each reply. The right place for your next message depends on how it relates to what the thread is already doing.

**Is it a follow-up on the same task?** Reply in the existing thread. Claude already has the context there.

**Is it a different task?** Start a new thread, for three reasons:

- The fresh session begins with full room for the work.
- It picks up any configuration changes made since the old thread began.
- Each piece of work stays reviewable on its own.

Piling many tasks into one thread has a limit, since the thread eventually grows past what a single session can hold.

**Did the discussion produce several independent tasks?** Stay where you are and ask Claude to open a thread for each one:

```text
@Claude open a separate thread for each of the three tasks we listed above.
```

**Do you want to continue the current discussion in a fresh thread?** Run this command:

```text
!fork
```

**Where should a new thread begin?** The location matters as much as the choice to start one. It determines what Claude can reach, who else is able to pick the work up, and which standing conventions apply. Before posting a new task, confirm that the place you have chosen suits it on all three counts.